A developer at an e-learning company has a spreadsheet with one column saying when Claude should speak in each course team's Slack channel. His import passes the cell text straight through, and every update returns `400`:

```json
{"settings": {"reply_mode": "mention_only"}}
```

The Claude Tag API (beta, Claude Enterprise organizations only) expects `reply_mode`, the setting for how Claude takes part in a channel, to be an object with a `type`. The corrected Update Slack Channel settings look like this:

```json
{"settings": {"reply_mode": {"type": "mention_only"}}}
```

Three malformed shapes return `400`, whether they go to a channel or a workspace: a string, an object with no `type`, and an object whose `type` is unknown. The known types are `automatic`, `mention_only`, `always_awake` and `thread`, so the import can check each cell against those four names before it sends anything.